**Where Clear attestation is and who can use it**

**Clear attestation** is an action on the Security posture page in claude.ai, available to a member who can attest on the page. It is in the control's details, in the actions menu at the end of the attestation's line. Some attestations have a button with a trash icon in place of the menu. An attestation that has ended on an automatic control or an information-only control is one of them.